# How to build a Claude Code status line by hand

This procedure produces a status line (the custom bar at the bottom of Claude Code) that shows the model, the current folder and the share of the context window in use. It uses Bash, which works on macOS and Linux. On Windows, a status line is configured with PowerShell or Git Bash.

**1. Write the script.** Save this as `~/.claude/statusline.sh`, where `~` is your home directory. It depends on `jq`, a command-line JSON parser that you may have to install.

```bash
#!/bin/bash
input=$(cat)

MODEL=$(echo "$input" | jq -r '.model.display_name')
DIR=$(echo "$input" | jq -r '.workspace.current_dir')
PCT=$(echo "$input" | jq -r '.context_window.used_percentage // 0' | cut -d. -f1)

echo "[$MODEL] ${DIR##*/} | ${PCT}% context"
```

The line `input=$(cat)` captures the session JSON that Claude Code sends on stdin. The `// 0` supplies a value when the percentage is null, and `${DIR##*/}` shortens the path to the folder name.

**2. Allow the shell to run it.**

```bash
chmod +x ~/.claude/statusline.sh
```

**3. Register it.** Add a `statusLine` field to your user settings in `~/.claude/settings.json`, or to your project settings. A `type` of `"command"` means "run this shell command", and `command` holds the script's path (an inline shell command is also accepted there).

```json
{
  "statusLine": {
    "type": "command",
    "command": "~/.claude/statusline.sh"
  }
}
```

**4. Save the settings file.** Claude Code reloads settings automatically and runs your script the moment you save, and the bar appears at the bottom of the interface.